The /cd and /takedown skills need a named approver for what they draft, so setup collects one for each of four actions in a single batch. Filing suit might go to the general counsel, the CEO or a business sponsor, an ordinary DMCA takedown is often delegated to counsel or brand protection, and soft letters and cease-and-desist letters each get an approver too. The results fill the template's approval table under `## Enforcement posture`. This step belongs to the cold-start interview of the ip-legal plugin in anthropics/claude-for-legal.